The owner of a Croatian ferry line asks whether its timetable assistant can chat in Croatian and Czech. The developer opens Anthropic's table of Global-MMLU scores, a multilingual benchmark, finds neither language among the 15 rows, and drafts a reply saying no.

That reply reads too much into the table. Its rows cover English plus 14 other languages, including Spanish, Arabic, Korean and Yoruba, for Claude Fable 5.2, Claude Opus 5.6, Claude Sonnet 5.6 and Claude Haiku 5.5. Claude is capable in many languages beyond those benchmarked, so an absent row means only that the table offers no figure.

The gap is filled by testing. The developer gathers typical passenger questions in Croatian and in Czech, sends them to the chosen Claude model, and has the answers checked language by language before promising anything.